Aisha runs coding experiments in throwaway containers that are deleted after an hour. Approving each step inside such a container feels pointless to her, and she is tempted to turn prompts off on her everyday laptop as well.

Claude Code's `bypassPermissions` permission mode skips permission prompts, which suits the containers. It is the wrong choice for the laptop. The mode should be used only in isolated environments, like containers or VMs, where Claude Code can't cause damage, because the skipped prompts include those for writes to protected paths such as `.git` and `.claude`. Some checks remain in place: there are actions that no mode auto-approves, and the cross-session messaging safeguards still apply. Aisha therefore uses `bypassPermissions` inside the disposable containers and keeps a different permission mode on her laptop.